Load tests at a grocery-delivery app spin up a throwaway workspace on Claude Platform on AWS. The engineer writing the teardown step looks for a delete call and an IAM action to go with it, and finds neither.

Workspaces cannot be hard-deleted. Archiving is the only way to retire one. The routes and their IAM actions are:

```text
CreateWorkspace   POST /v1/organizations/workspaces
ListWorkspaces    GET  /v1/organizations/workspaces
GetWorkspace      GET  /v1/organizations/workspaces/{id}
UpdateWorkspace   POST /v1/organizations/workspaces/{id}
ArchiveWorkspace  POST /v1/organizations/workspaces/{id}/archive
```

The test harness needs `CreateWorkspace` for setup and `ArchiveWorkspace` for teardown, each with the `aws-external-anthropic:` prefix. If it also lists workspaces to find leftovers, `ListWorkspaces` is account-scoped and needs `Resource: "*"`. A deny on `aws-external-anthropic:Delete*` does not block the archive call.